**Q: ICD-10 codes in Claude Code: what do I install?**

In Claude Code, the ICD-10 integration is set up by installing Anthropic's healthcare plugin. Add the marketplace first, then install the plugin:

```
/plugin marketplace add anthropics/healthcare
/plugin install healthcare@healthcare
```

Restart Claude Code after the install. Then run this command and verify that the server named ICD10 Codes is connected:

```
/mcp
```

With the server connected, Claude can search, validate and explore the 2026 ICD-10-CM diagnosis codes and ICD-10-PCS procedure codes. A simple first test is the prompt "Validate code E11.65 for HIPAA billing. Is this code specific enough or is it a category header?"